Kwame runs operations for a customer support center. His agents keep asking which Claude model to pick, and he would prefer a short list with a sensible starting choice, while the data team keeps a wider selection.

On a Claude Enterprise plan, model access is part of a custom role, the set of permissions assigned to a group. In Organization settings > Roles, Kwame's admin opens the support role and goes to the Models tab. There the admin selects which models the role can use. Three further settings are optional: a maximum effort level for each model, a default model for the role, and a default effort level for the role. Clicking "Save role" stores the configuration.

The data team gets a separate role with more models selected. Both roles govern only members whose role is set to "Custom."